# Two ways to create a scheduled task in Claude, compared

With scheduled tasks in Claude Cowork, on paid plans, you explain recurring work once and Claude delivers it on a schedule, such as a briefing each morning or a report each Friday. Tasks can run in the cloud, which lets them continue while your computer is off, and you can also start one on demand.

| | Describe it to Claude | Fill it in yourself |
|---|---|---|
| Starting point | Any conversation | **Scheduled** in the left sidebar or under **Explore**, then **New task > Set up manually** |
| What you supply | The task and how often it should run | Task name, prompt, approval mode, and frequency |
| Last step | If asked to confirm, review the name, schedule, and instructions, then select **Schedule** | Save the task |

**Describing it.** One sentence can be enough to start: "Every Monday at 9 AM, summarize last week's messages in my team's Slack channels." Claude may come back with questions about the details before anything is scheduled. In the legacy interface, where the message box shows **Chat** and **Cowork**, this route starts at **Scheduled** in the left sidebar, followed by **New task > Create with Claude**.

**Filling it in.** Frequency choices include hourly, daily, weekly, on weekdays, and manually. Two further fields are optional: the model to use and the folder Claude should work in. If **Scheduled** isn't visible, claude.ai/scheduled-task leads to the same place.